# How to Roll Out Claude Code to a Team on a Claude Console Account

**1. Check the editors your developers use.** Claude Code supports VS Code, Cursor and other VS Code forks, along with IntelliJ, PyCharm and other JetBrains IDEs. Microsoft Visual Studio 2022 is a different product from VS Code, and Claude Code currently has no integration for it.

**2. Add the people.** Put each user directly into your Console organization with either the Claude Code User role or the Developer role. No further provisioning is needed. In particular, do not create API keys by hand in the Claude Code workspace.

**3. Have each person sign in.** From inside Claude Code, the user runs the command below and picks the intended Console account.

```
/login
```

**4. Distribute environment variables.** Write a wrapper script that sets your custom variables and then launches Claude Code, and have the team start Claude Code through it.

**5. Define permissions.** Use `.claude/settings.json` files containing allow and deny lists. Patterns with the `*` wildcard do not always match the way you expect, so test the rules thoroughly before relying on them.

**6. Share team knowledge.** Claude.md files are currently the main way to give a team shared memory in Claude Code. An IT team can place a standardized Claude.md file in the `.claude` directory of every machine, which gives the whole organization a consistent configuration. More advanced team memory features are being explored but are not available yet, so plan around Claude.md files.